A freelancer keeps one client's API key exported in her terminal profile and wonders whether it will be picked up by mistake when she runs a sample app with a different key. In Anthropic's Deal Desk workshop, built on the Claude Managed Agents API, it won't. Each of the two apps, `starter/` and `solution/`, reads its own `.env`, which `setup.sh` syncs from the `.env` at the repository root. The file `lib/anthropic.ts` reads that `.env` directly, so an `ANTHROPIC_API_KEY` exported in the shell does not shadow the value in the file. The key Deal Desk uses is the one she fills into the root `.env`, which `./bin/setup.sh` copies into each app.